To register GitHub Actions as an issuer that an Anthropic organization trusts, a Terraform configuration needs the issuer URL `https://token.actions.githubusercontent.com` and a slug such as `github-actions`. That pairing is the documented example for the Anthropic Terraform provider's `anthropic_federation_issuer` resource, which records external OIDC identity providers for the RFC 7523 jwt-bearer grant. The full block is four lines long:

```terraform
resource "anthropic_federation_issuer" "example_federation_issuer" {
  issuer_url = "https://token.actions.githubusercontent.com"
  name       = "github-actions"
}
```